**Q: My tool runner uses stop sequences, a forced tool choice and a structured output format. Do I have to strip those before compacting?**

The Anthropic Python SDK tool runner strips them for you. With the `compact-2026-09-04` beta, when `runner.compact_before_next_turn()` leads to a compaction request, the runner omits these params because the API rejects them alongside `compaction`:

- `context_management`
- `stop_sequences`
- a `tool_choice` that forces a tool, meaning `any` or `tool`
- the output format, whether `output_format` or `output_config["format"]`, including the format inside each of the `fallbacks`

Once the compaction is done, the runner sends all of them again on later requests. One thing it doesn't work around: if `context_management` has a `compact_*` edit, `compact_before_next_turn()` raises.